For months, a 3D-printer support bot on Amazon Bedrock has used a home-made function to recap long troubleshooting chats. The developer learns that thinking in turns kept after a recap written by app code fails the prefix check, the test of earlier thinking blocks against the conversation that produced them.

Having the API write the summary fixes this, because the check accepts that swap. Amazon Bedrock offers compaction and preserved thinking in beta through its Messages API, with the `compact-2026-09-04` beta header, for four models: Claude Haiku 5.5, Claude Sonnet 5.5, Claude Opus 5.5 and Claude Fable 5.1.

Five models that the Claude API supports are absent from the Amazon Bedrock list: Claude Fable 5.2, Claude Opus 5.6, Claude Sonnet 5.6, Claude Mythos 5.2 and Claude Mythos 5.1. The bot needs one of the four listed models.